`user.email_address`, `started_by_user`, and `claude_project_id` are always `null` in the `session` envelope, the object describing the session that the Compliance API's remote session messages endpoint returns next to the messages. For Claude Enterprise organizations that need these three values, the place to read them is the remote session list, `GET /v1/compliance/apps/sessions/remote`. `scheduled_task_id` behaves differently: the envelope carries the same value for it that the list endpoint reports.